# Annotated commit history: a monorepo moves from Claude Sonnet 4.6 to Claude Sonnet 5.6

The repository holds several independent services. Each commit below fixed one incompatibility, and its message records why.

**`planner: change advisor to Claude Fable 5.1`**
The advisor tool (beta) names a model that gives advice. Claude Sonnet 5.6 allows ten: Claude Mythos 5.2, Claude Mythos 5.1, Claude Mythos 5, Claude Fable 5.2, Claude Fable 5.1, Claude Fable 5, Claude Opus 5.6, Claude Opus 5.5, Claude Opus 5, and Claude Sonnet 5.6. Anything else, Claude Opus 4.8 and Claude Sonnet 5.5 included, fails with a 400 error.

**`planner: delete advice viewer`**
The debug panel printed the advisor's text. For Claude Sonnet 5.6 the advice is encrypted inside an `advisor_redacted_result` block, so our code has nothing readable to display.

**`summaries: cap batch max_tokens at 128000`**
We sent the `output-300k-2026-03-24` beta header for long reports. It doesn't lift the output limit on Claude Sonnet 5.6. The API would still accept the batch and then mark each over-limit request `errored`. Long reports are now split across requests.

**`gcp-chat: leave regional endpoint`**
Claude Models on Google Cloud (Google managed) offers Claude Sonnet 5.6 on global and multi-region endpoints, and regional ones don't serve it. This applies to us as Claude Sonnet 4.6 users, and also to code from Claude Sonnet 4.5, Claude Sonnet 4 and Claude Haiku 4.5.

**`helpdesk: probe MCP server names`**
The MCP connector on Claude Sonnet 5.6 refuses names that are empty, overlong or contain an unsupported character, such as the colon in `localhost:8080`. Our `crm-tools` and `kb_search` are short and use only ASCII letters, hyphens and underscores (digits are also fine), so they stay. For the rest, a script sends the model a request listing each server and logs any 400 error, which states the limits.